The last company-wide tool launch at Camille's events business lost momentum after a promising start. Now she is sponsoring an effort to bring an AI assistant to the entire sales force, and she wants to know in advance what tends to go wrong and what to do first.

Anthropic's guide "Building an AI-native revenue organization," announced September 15, 2026, includes material on both. Anthropic says the guide shares "the pitfalls that stall org-wide rollouts, and checklists for getting started." The rollouts in question are those of Claude across a sales organization. Camille can read the pitfalls to check her plan for known causes of stalling, then work through the checklists as she begins. The same guide also contains a maturity model, setup decisions, a three-phase rollout plan and a way to measure return on investment.